**An unreadable config file on a shared build machine**

Oleg, a systems administrator, tightened file permissions on a shared build server. The next morning a developer reports that `claude --worktree` no longer starts and shows this message:

```
Could not read the repository git config to neutralize filter drivers
```

The error comes from worktree creation in Claude Code, the step that builds a separate working directory for a session. Claude Code skips the filter drivers defined in a repository's own config at this step, since each driver is a shell command that anything with write access to the repository could have added. The message means Claude Code couldn't read the repository's `.git/config`, and file permissions are one example of a cause.

Oleg checks the permissions on `.git/config`, makes the file readable for the developer's account, and has the developer retry the command.